**Help-center article: the Claude approval page looks different from our screenshots**

To pay for an app's Claude usage from your own Claude organization, you approve Linked billing, a beta feature of Claude Platform OAuth, at `auth.claude.com`. What appears depends on your Claude account, so these variations are normal.

**It asks me to sign in, but I already am.** The page can request a fresh sign-in from people who are signed in. Sign in and carry on.

**It shows my personal account.** The page works with whichever Claude account your browser is signed in to, and it offers that account's organizations only. It displays the account and has a way to switch. The app that sent you can't make this choice for you; even the OpenID Connect parameters `prompt=select_account` and `login_hint` leave the account unchanged.

**I never saw "Select an organization".** That screen is skipped when you belong to a single Claude Platform organization. Organizations that have nothing but a Claude subscription aren't part of the count.

**The list includes organizations that I can't link.** With several Claude Platform organizations you can get the screen even if only one qualifies, and the others are listed too. Linking requires the Admin or Billing role in the organization that you link.

**It says "Set up Claude Platform".** Your account isn't in any Claude Platform organization. The option opens the Claude Console, where you create one, and then brings you back to the approval. Set up billing for the new organization as well: until that's done, the app's requests billed to it are answered with `user_profile_not_billable`.